**What it means for an Agent Skill to trigger, and how to measure it**

An agent that supports Agent Skills decides whether to load a skill mainly from the `description` field in the skill's `SKILL.md` frontmatter. A trigger test measures how well that description works. It uses eval queries, which are realistic user prompts, each labeled with a `should_trigger` value of `true` or `false`.

The procedure is direct. Install the skill, send each eval query through the agent, and observe whether the agent invokes the skill. The skill has to be registered and discoverable first, and the mechanism differs by client: it may be a skills directory, a configuration file or a CLI flag.

A skill has triggered when the agent loaded its `SKILL.md`. It has not triggered when the agent went ahead without consulting it. Most agent clients show which skills were consulted through some form of observability, such as execution logs, tool call histories or verbose output.

A query passes in two cases:

- `should_trigger` is `true` and the skill was invoked.
- `should_trigger` is `false` and the skill was not invoked.

One run is weak evidence, because model behavior is nondeterministic and the same query might trigger the skill on one run but not the next. Each query is therefore run several times, with 3 as a reasonable starting point. The fraction of runs in which the skill was invoked is the query's trigger rate. A should-trigger query passes when its rate is above a threshold, and a should-not-trigger query passes when its rate is below it. A reasonable default threshold is 0.5. With three runs, two invocations give a rate of about 0.67, which passes a should-trigger query and fails a should-not-trigger query.